**Prefetching skills on connect**

*For speed, I want my MCP host to download all of a server's skill files as soon as it connects, or at least once the user approves a skill. Allowed?*

Neither is allowed by SEP-2640, the MCP Skills Extension proposal (created 2026-04-23, status Final). Hosts MUST NOT retrieve a skill's files ahead of need, and that covers connection time, listing time and approval time. Fetch a skill's `SKILL.md` when the skill is loaded, and fetch each supporting file when it is read. The reason is server load. A server may publish many skills with many files each, and if every connecting host downloaded everything, the load would grow with the size of the catalog instead of with actual use.